A newsroom keeps its article archive server on Kubernetes and reaches it from Claude Enterprise. The on-call engineer has finished routing the tunnel through the network's HTTP forward proxy. She has been opening pod logs one at a time and wants a quicker look at all of them.

On a Helm install of the MCP tunnel stack, two commands cover the connection check. The first lists the gateway pods, and the second searches their tunnel client logs:

```bash
kubectl -n mcp-tunnel get pods -l app.kubernetes.io/component=gateway
kubectl -n mcp-tunnel logs -l app.kubernetes.io/component=gateway -c tunnel-client --prefix --tail=-1 |
  grep -E "relay authenticated|at capacity"
```

A `relay authenticated` line means that Anthropic accepted the connect token. She expects `2/2` under `READY` for each pod, her route names in those lines, and no `at capacity` line. An install with another name uses that name in place of `mcp-tunnel`.